Dana maintains a Windows app that a fitness studio uses for remote coaching. The console says transcription started, but the caption panel stays blank for the whole call.

The Zoom plugin's live transcription guide for the Zoom Video SDK for Windows, found in the anthropics/knowledge-work-plugins repository, covers this under "No Messages Received." It gives two causes: no one is speaking, or audio is not connected. If the coach is clearly talking, the audio connection is the one to check.

The guide's fix is a matter of order. Inside `onSessionJoin()`, the delegate callback for joining a session, the app connects audio first and then starts transcription:

```cpp
void onSessionJoin() override {
    sdk->getAudioHelper()->startAudio();  // Connect audio first
    transcription->StartTranscription();
}
```

Here `transcription` is the example's `TranscriptionManager` wrapper object.